**Restricting where Claude Code HTTP hooks can point**

*Is there a way to allow HTTP hooks only to our hooks server and localhost?*

Use `allowedHttpHookUrls`, the Claude Code setting that limits which URLs HTTP hooks can target. It takes an array of URL patterns in which `*` is a wildcard. The key is unset by default, so any URL is allowed until you define a list.

```json
{
  "allowedHttpHookUrls": ["https://hooks.example.com/*", "http://localhost:*"]
}
```

These two patterns permit any URL under `https://hooks.example.com/` and any `http://localhost` URL. A hook covered by the list runs only if its URL matches a pattern. Put the key in managed settings to cover hooks your organization deploys, or in any settings file to cover other hooks. Arrays merge across settings files.